**Q: What did Palo Alto Networks think of Anthropic's attitude toward security?**

Gunjan Patel, Director of Engineering at Palo Alto Networks, spoke well of it in the Claude Platform case study about his company's use of Claude on Google Cloud. In his words, "Anthropic prioritized safety and security a lot more than other LLMs." He added that Anthropic discusses security and safety implications in every meeting. Patel linked this to his employer's line of business, saying, "As the largest cybersecurity company, that's a big deal for us." The comparison with other large language models is Patel's own assessment, offered while explaining why his team chose Claude.